**`slack_workspace_id` and `slack_channel_id`**

`slack_workspace_id` and `slack_channel_id` are query parameters of the Claude Tag API (beta, Claude Enterprise organizations only) that filter lists by Slack's own IDs, revealing the API's ID for a record. List Slack Workspaces takes the first. List Slack Channels takes both and requires `slack_workspace_id`. SDK spellings vary by language:

| SDK | Workspace | Channel |
| --- | --- | --- |
| Java | `slackWorkspaceId` | `slackChannelId` |
| PHP | `slackWorkspaceID` | `slackChannelID` |
| C#, Go | `SlackWorkspaceID` | `SlackChannelID` |